When existing members of a Claude Enterprise organization still have their old role or seat tier after an admin edited the SCIM group mappings, which tie identity provider groups to roles and seat tiers, the change has not been applied to them yet. Updates to seat provisioning or seat roles made through a mapping don't reach current members on their own. To recompute their roles and seat tiers, the admin triggers a manual sync by clicking "Sync" once the new mapping is saved.